Formulas break when headers are added to a worksheet after the formulas are written, just as walls collapse when they go up before the foundation is poured. To avoid this, a model's headers and labels go in first, followed by every section divider and blank row. Only then are formulas written against the locked row positions, and they are tested as soon as they are created. The construction comparison and the sequence both come from the row planning process in the dcf-model skill, Anthropic's discounted cash flow model builder in the anthropics/financial-services repository.